**An append-only `messages` list**

`messages` only grows in Anthropic's Python loop for reminding a quiet Claude agent. Each assistant `response.content` is appended, and every turn-scoped reminder (a beta system message with `clear_at`, in force until the next user message) remains after it has been sent. Removing nothing has two benefits on the Claude API: the prompt cache keeps matching, and thinking blocks that come later stay valid.

```python
messages.append({"role": "assistant", "content": response.content})
messages.append({"role": "user", "content": results})
messages.append(
    {"role": "system", "content": REMINDER, "clear_at": "next_user_message"}
)
```

Here `results` holds the tool results and `REMINDER` the request for an update.